**Office hours: "My worker restarted and the conversation lost its reasoning"**

*My agent on Claude Fable 5.1 works until the container is redeployed. I didn't touch `messages`. What broke?*

Preserved thinking on the Claude API checks that everything ahead of a replayed `thinking` block is unchanged, and that covers `system` and `tools`. A restart or resume that derives both again yields `system_and_tools_changed`, kind `multiple`. A connector landing on request 2 produces it as well.

*How do I confirm it?*

Run the request-diff script `prefix_diff.py` across the restart. You should see a system line and a tools line together. `system[i] changed at char N` alone would be `system_rerendered`: per-request content such as the time, the cwd or a version string went into the prompt, so look for environment reads near the prompt builder. `tools: X description changed at char N` alone would be `tool_schema_changed`, a same-named tool whose description or schema was built from templates or state.

*And the fix?*

Persist the first rendering of the prompt and each tool definition as sent, then replay those bytes after restarts and after model switches.

*When may I render again?*

At a new conversation, at a user-invoked reset, or on a request after compaction that carries no thinking blocks.

*Surely switching models counts?*

It doesn't. If the re-rendered text persists into later requests on the model that minted the blocks, it breaks them. Even a fixed prompt per model can fail when one model that runs the check reads blocks from another that runs it. On 2026-12-16, on the Claude API in `"error"` mode, such a switch from Claude Sonnet 5.5 to Claude Opus 5.5 returned a 400.